**Uploads travel one way**

After a client sends a file to a self-hosted Claude Managed Agents server, the client can't download that upload again. The file still appears when the client lists files, its metadata can be read, and the client may delete it. An application that needs the original content later should therefore retain its own copy. These limits belong to the Files API, which self-hosted servers offer in preview.